**Not penalizing a plant for scheduled maintenance**

A plant that carries out maintenance correctly would see its availability fall if scheduled maintenance windows were treated as stoppages. The fix is to take a scheduled PM (planned maintenance) window out of planned production time, the denominator in availability = run time / planned production time, so it does not count as unavailability. That treatment is laid down in `reference/oee.md`, the OEE guidance for the `daily-production-report` skill of Claude for Manufacturing, an Anthropic plugin.